**Q: Am I right that the WordPress Lead Generation & CRO - Automations.app plugin for Claude is really just a popup tool?**

No. Exit-intent popups are one of seven topics that its Claude marketplace listing names. The plugin has six skills, and between them they cover:

- conversion rate optimization (CRO)
- Gutenberg and Elementor forms
- blog lead magnets
- exit-intent popups
- missing form notifications
- email follow-up
- UTM attribution

That range runs from capturing a visitor on a blog post or form, through the emails that follow, to measuring where leads came from. A site owner with no interest in popups could still use the plugin to work on an Elementor form or to investigate form notifications that have gone missing.